**Following contract workflows without switching tools**

Staying on top of a contract workflow means knowing whose turn it is. A user needs to see which contracts call for their own action, which are held up waiting on other people, and which are finished, along with who has already signed and who has not yet done so. One Claude marketplace listing claims to provide this view "without switching tools", and the plugin it describes is Signeasy.